**"Add the new CA to the tunnel" and its place in the sequence**

"Add the new CA to the tunnel" is the third step when you replace the certificate authority (CA) of a server certificate supplied to a Claude Enterprise MCP tunnel. It is done together with an Owner (Owner or Primary Owner in claude.ai). It follows creating the new CA and precedes deploying any certificate from it. The tunnel has a limit of two CAs, so room for the new one is arranged during preparation.